# Scenario: an operations team plans its incident tooling

An operations lead and an engineer are choosing recipes from the Claude Cookbook (platform.claude.com/cookbook) for their incident work.

The lead asks whether an agent can act on a problem and not only report it. The engineer points to "The site reliability agent," published in February 2026 and built with the Claude Agent SDK. Its incident response agent has read-write MCP (Model Context Protocol) tools, so it can change things as well as inspect them. The recipe covers three jobs that the agent does autonomously: diagnosis, remediation, and post-mortem documentation.

Next, the lead notes that incidents can last a long while and asks how the agent's context should be managed. The engineer suggests reading "Context engineering: memory, compaction, and tool clearing" (March 2026) before committing to a design. It sets those three strategies for long-running agents side by side and describes the situations that suit each, the cost of each, and how they can be composed.

The last question concerns years of old incident write-ups, which are all unstructured text. The lead wants to ask things like which services connect to a given outage through a shared dependency. For this, the engineer proposes "Knowledge graph construction with Claude" (March 2026). A knowledge graph stores entities and the relations between them, and the recipe uses Claude to extract entities, mine relations, remove duplicates, and run multi-hop queries that follow several links in the graph.

They assign one recipe to each need: incident response, context strategy, and querying old reports.